A network team opening firewall rules so Claude can reach an agency's Microsoft 365 mail and calendars should allow outbound HTTPS from members' own devices to Microsoft's hosts. The core destinations are the Microsoft Entra sign-in host and the Microsoft Graph host matching the tenant's cloud, with SharePoint and OneDrive hosts added for file downloads. Anthropic hosts play no part in these particular calls, because the traffic goes straight from each machine to Microsoft. This is how the Microsoft 365 connector in Claude Desktop works under Claude for Government.